Browsers can refuse to deliver Claude for M365 exports (from Excel, PowerPoint, Word, or Outlook) to an OpenTelemetry collector in a private range such as `10.0.0.0/8`. If the browser's developer tools show that exports do not arrive, move the collector to a public IP address, or place a relay to it there. Access can remain restricted by a firewall. The public endpoint should also require an authentication header, the one the administrator sets for the add-in with `otlp_headers`.